**I pointed my OpenAI SDK app at Claude and kept my carefully polished prompt. The results seem off. Is the comparison fair?**

Possibly not. A prompt that you have revised many times against OpenAI models is probably fitted to OpenAI in particular. Anthropic's OpenAI SDK compatibility layer, which lets you call the Claude API from an official OpenAI SDK, is meant mainly for testing and comparing model capabilities, so the prompt is worth a second look before you judge the output. Consider adapting it for Claude with the help of Anthropic's Prompting best practices guide, then run your comparison again with the reworked version.